Before his team adds anything to its tools, an IT coordinator at a small research institute likes to know whether anyone has checked who made it. A colleague has asked about the ToolUniverse plugin, so he looks for a sign of who stands behind it.

The ToolUniverse listing in the Claude marketplace on claude.com answers this in its "Developer tier" field, which reads "Verified." The listing explains the label in one sentence: "Verified plugins come from developers whose identity Anthropic has verified."

He can therefore tell his colleague that Anthropic has verified the identity of the developer behind ToolUniverse. The definition speaks about the developer's identity, so that is how he words it in his reply. A "Learn more" link sits beside the explanation on the listing.